"Something went wrong" is the only message a real-estate valuation app shows when Claude's sandboxed work fails, and the support team wants to know what actually happened in each case.

The app uses the Claude API's code execution tool, which gives Claude two sub-tools: `bash_code_execution` for shell commands and `text_editor_code_execution` for viewing, creating and editing files. Either one can return four shared values in the `error_code` field of its tool result:

- `unavailable`: the tool is temporarily unavailable
- `execution_time_exceeded`: the call ran past the maximum execution time
- `invalid_tool_input`: invalid parameters were provided to the tool
- `too_many_requests`: the rate limit for tool usage was exceeded

One handler that covers these four codes therefore works for both sub-tools, and each code can map to its own support message. Two more codes belong to one sub-tool each: `output_file_too_large` for bash and `file_not_found` for the text editor.